Follow-up turns in an MCP connector (beta) conversation with images have three rules in the Claude Messages API. The assistant message, including any image a Model Context Protocol (MCP) tool returned, goes back unchanged. The `mcp-client-2026-11-21` header stays on the request, since another `mcp-client` header with an image in an `mcp_tool_result` block returns a 400 error. The images sent back count toward that request's image limits.